**Was the Builder stage at Code with Claude London: Extended about actual demos and code? That's my impression.**

That impression is correct. The Builder stage on 20 May 2026 was devoted to working demos, real code and the techniques behind each. Anthropic framed it on the view that shipping real software no longer requires a CS degree or an engineering team; what it takes, in Anthropic's words, is "a problem you understand and the will to solve it." One scheduled example was "How I used Claude Code to build an AI road appraisal tool" by Philip Kyeyune Kazibwe of the Centre for Infrastructure.